**The `result` and `error` fields of an MCP task**

`result` and `error` are the fields that report a task's outcome in MCP Tasks, the Model Context Protocol extension for asynchronous operations. When the task's status reaches `completed`, `result` holds what the original request would have returned synchronously. When the status is `failed`, `error` holds the JSON-RPC error. A client polling with `tasks/get` checks the status to know which of the two fields to read.